**A teammate mentioned that a pop-up appears when someone adds our connector from a suggestion in a Claude chat. What's in it, and what does it do for us?**

That pop-up is the dialog box for signing in with Claude, a Beta Service. Once your connector supports it, Claude displays the dialog when a person adds the connector from a chat suggestion or from the Connectors Directory. It offers two choices: **Continue with Claude** and **Use a different login**.

The first choice serves people who have never used your application. By clicking **Continue with Claude**, a new user can sign up for your application during the same flow that adds the connector. The second choice is for someone who wants to log in another way. Because the feature is prerelease, its behavior can change during the beta.